A student has found an example project she likes among Anthropic's starter apps for the Claude API and wonders how to get it running on her laptop.

In Anthropic's claude-quickstarts repository, each quickstart project comes with its own README and setup instructions, so that file is the place to check for specifics. The general sequence has five steps:

1. Clone the repository.
2. Navigate to the specific quickstart directory.
3. Install the required dependencies.
4. Set up your Claude API key as an environment variable.
5. Run the quickstart application.

These are the steps that projects generally follow. For step four she needs a Claude API key, and anyone without one can sign up for free at console.anthropic.com.